Among Anthropic's Mythos documents, the Claude Mythos Preview System Card is the one devoted to a single model. It gives detailed documentation of Claude Mythos Preview and can be opened at https://www.anthropic.com/claude-mythos-preview-system-card. Claude Mythos 5, Claude Mythos 5.1 and Claude Mythos 5.2 are arranged differently, as each of them shares a system card with the Claude Fable model of the same version.